When every formula in an exported Claude Sheet shows `#VALUE!` where a result should be, the explanation can be that the Sheet's formulas could not be calculated in time. A cell that held a formula but now holds only a value has a different cause: formulas that the .xlsx format cannot hold are replaced by their results. Both behaviors belong to the .xlsx export from the Compliance API endpoint `GET /v1/compliance/apps/code/artifacts/{artifact_id}/content`, named Download Code Artifact Content.